**Q: Can I get Anthropic's Legal plugin for Claude Cowork, and would it be the same one their lawyers use?**

It is available, but it differs from the internal version. The Legal plugin is open-source on GitHub alongside Anthropic's other knowledge-work plugins. Anthropic's guide "How teams at Anthropic use Claude Cowork" explains that nothing about it is proprietary: "It's system instructions, not case law."

The same guide says the plugin is generic out of the box and gets good when customized. The version that Anthropic Legal runs internally has the team's playbooks, its risk frameworks and what the team calls the Legal Constitution built in.